**Viewing GitHub pull request comments in Claude Code**

In Claude Code v2.1.91 and later, you read pull request comments by asking Claude directly to show them. A dedicated command used to handle this: `/pr-comments [PR]`, which v2.1.91 removed. Earlier versions needed the `gh` CLI for it, and the command retrieved and showed a GitHub PR's comments, taking either a PR number, a PR URL, or no argument, in which case it found the current branch's PR.